**`transcript_read_server_busy` and the `retry-after` header**

`transcript_read_server_busy` accompanies a 429 that the Compliance API local session messages endpoint (Claude Enterprise) might return for a very large session. Look for it in `error.details.error_code`. The organization has not exceeded a rate limit when this code appears. Pause for as many seconds as the `retry-after` header specifies, then repeat the request with nothing altered; if it included a `page` value, send that same value again.